# Code review: moving a List Events script to Claude Platform on AWS

**Change under review.** A shell script lists the events of a session in the Claude Managed Agents beta. It was written for the Claude API, and the team now wants it to run against Claude Platform on AWS. The starting version is correct for the Claude API:

```bash
curl https://api.anthropic.com/v1/sessions/$SESSION_ID/events \
    -H 'anthropic-version: 2026-10-21' \
    -H 'anthropic-beta: managed-agents-2026-04-01' \
    -H "Authorization: Bearer $ANTHROPIC_API_KEY"
```

The pull request replaces only the hostname and leaves everything else alone.

**Comment 1, hostname: approved.** The new host, `aws-external-anthropic.$AWS_REGION.api.aws`, is right. The AWS region is part of the hostname, so the script now needs `AWS_REGION` to be set. The path `/v1/sessions/$SESSION_ID/events` is unchanged.

**Comment 2, authentication: change requested.** Remove the `Authorization: Bearer` line. On Claude Platform on AWS this request authenticates with SigV4, the AWS request-signing scheme, rather than with an Anthropic API key. Use curl's `--aws-sigv4` option with the service name `aws-external-anthropic`, pass the access key ID and secret through `--user`, and send the session token in `x-amz-security-token`.

**Comment 3, workspace: change requested.** Add the `anthropic-workspace-id` header, which identifies the workspace on this platform.

**Comment 4, version and beta headers: keep.** The values `anthropic-version: 2026-10-21` and `anthropic-beta: managed-agents-2026-04-01` are identical on the Claude API, Claude Platform on AWS and Google Cloud (Anthropic managed).

**Suggested version:**

```bash
curl https://aws-external-anthropic.$AWS_REGION.api.aws/v1/sessions/$SESSION_ID/events \
    -H 'anthropic-version: 2026-10-21' \
    -H 'anthropic-beta: managed-agents-2026-04-01' \
    --aws-sigv4 "aws:amz:$AWS_REGION:aws-external-anthropic" \
    --user "$AWS_ACCESS_KEY_ID:$AWS_SECRET_ACCESS_KEY" \
    -H "x-amz-security-token: $AWS_SESSION_TOKEN" \
    -H "anthropic-workspace-id: $ANTHROPIC_AWS_WORKSPACE_ID"
```